**`write:members` changes roles, so why isn't it enough for `managed`?**

*I'm moving existing members to the `managed` role through the Admin API.*

The `managed` role is a special case that takes two scopes. To assign it, a Claude Enterprise Admin API key must hold `write:members` and `write:rbac_groups` together. That requirement applies whether you change an existing member's role or put the role on an invite.

You need the identical pair to assign groups on an invite. If the script also lists members or groups before it makes changes, add `read:members` and `read:rbac_groups`, since these write scopes don't cover read endpoints. Neither write scope is a Compliance API scope, so only the primary owner can select them.